**Q: How would Claude select a whole paragraph, or hold Ctrl and Shift while clicking, in a browser I run for it?**

Both are covered by the click members of the browser use tool (`browser_toolset_20260801`). There are five: `left_click`, `right_click`, `middle_click`, `double_click`, and `triple_click`.

For the paragraph, `triple_click` clicks the left button three times, which typically selects a line or paragraph. `double_click` also uses the left button.

For held keys, each of the five takes an optional `modifiers` input, a chord that stays pressed during the click. `"ctrl+shift"` handles your second case, and `"shift"` alone is another valid value. Every click member can aim at a coordinate or a referenced element, and your application performs the click through its own browser automation.